One shared working directory or a fresh sandbox per session: a prebuilt worker can run agent sessions either way on your own machines, and neither layout is HIPAA eligible. The reason is that self-hosted workers belong to Claude Managed Agents, a beta on the Claude API and Claude Platform on AWS. Its HIPAA status, "Not eligible", reaches every sub-feature, so the worker takes that status from the product as a whole.